**Q: Paralegal at a firm, working from a Bates-numbered production. I gather `--documents` is the chronology mode meant for me in the litigation-legal plugin?**

Yes, `--documents` is the default for firm associates and paralegals in the chronology skill of Anthropic's litigation-legal plugin, found in the claude-for-legal repository. This mode focuses on production documents. It reads the case theory from the plugin's configuration and then extracts events from an eDiscovery export, a custodial file set or a Bates-numbered production like yours. The output is production-centric: it sets out what the documents show, with Bates citations, and tags the events according to the case theory.